**Worked example: a bedtime-story command that prints as Claude writes**

A developer wants a small TypeScript script that asks Claude Opus 5.6 for a story and shows the words as they are produced, without waiting for the whole reply. The Claude API TypeScript SDK does this with streaming, in which the response is delivered as a sequence of events.

*Step 1: open the stream.* `client.messages.stream(...)` takes `model`, `max_tokens` and `messages` and returns an object that a `for await` loop can consume.

*Step 2: keep only the answer text.* New content comes in `content_block_delta` events, and `event.delta.type` says what kind of content each one holds.

```typescript
import Anthropic from "@anthropic-ai/sdk";

const client = new Anthropic();

const stream = client.messages.stream({
  model: "claude-opus-5-6",
  max_tokens: 64000,
  messages: [{ role: "user", content: "Write a story about a lighthouse keeper" }],
});

for await (const event of stream) {
  if (
    event.type === "content_block_delta" &&
    event.delta.type === "text_delta"
  ) {
    process.stdout.write(event.delta.text);
  }
}
```

*Step 3: understand the second condition.* The request has no `thinking` parameter, yet thinking is not switched off. On Claude Opus 5 and later and Claude Sonnet 5 and later, leaving the parameter out yields adaptive thinking. A delta can therefore not be assumed to be answer text. A `"text_delta"` keeps its string in `event.delta.text`, while a `"thinking_delta"` keeps its string in a different field, `event.delta.thinking`. Testing for `"text_delta"` first means that the script reads `event.delta.text` only from events that carry it, and the terminal shows the story alone.